A computer science student building a video chat program for a course project in C++ wonders which declaration files she should see on disk and where the compiler should look for them. According to the Zoom plugin's build errors guide for the Zoom Video SDK for Windows, the expected project layout keeps the headers in `SDK/h/`. That folder contains four named files and a `helpers/` subfolder with further `.h` files:

```
SDK/h/
├── zoom_video_sdk_api.h
├── zoom_video_sdk_interface.h
├── zoom_video_sdk_delegate_interface.h
├── zoom_sdk_raw_data_def.h
└── helpers/
    └── *.h
```

The guide lists both folders under C/C++ → General → Additional Include Directories in Visual Studio, as `$(SolutionDir)SDK\h` and `$(SolutionDir)SDK\h\helpers`. Two of the headers also resolve specific errors: `zoom_sdk_raw_data_def.h` fixes an undeclared `YUVRawDataI420`, and `zoom_video_sdk_interface.h`, together with the SDK namespace, fixes an undefined `IZoomVideoSDK`.